Whenever Liam uses `/design-handoff`, the skill in Claude's Design plugin that generates developer handoff specs from a design, he follows up with the same corrections so the spec matches how his game studio's engineers like it. He keeps those corrections in a note and pastes them in.

A plugin skill is a starting point, and Liam can customize it with his own practices and expertise, or save what he has done as a skill of his own. At the end of a task in Claude Cowork he sends:

```
Make what we've done in this task so far into a skill, or edit the /design-handoff skill with my feedback.
```

It takes a few minutes of conversation with Claude, and the skill runs with his standards from then on.